**Q: In Claude Managed Agents, does the agent grade its own output against a rubric and then wait for me to retry it?**

Neither part is accurate. Rubrics in Claude Managed Agents, a managed agentic service, let you verify outcomes against a rubric using a separate grader agent, so the check isn't done by the agent that produced the work. Failures loop back for rework automatically, without you triggering a retry. Delba de Oliveira's July 22, 2026 article "Building verification loops in Claude Code with skills" listed the feature as beta, alongside other verification options such as the `/verify` skill and GitHub Actions.